Priya is writing a small C# service so that Claude can tell her hiking club about storm warnings. On calm days the National Weather Service sends back nothing to report, and she isn't sure what her code should return then.

The C# weather server from the Model Context Protocol (MCP) "Build an MCP server" tutorial (docs version 2026-07-28) handles exactly this case. Its `GetAlerts` tool, a function the model can call with user approval, takes the `features` array from the alerts response and checks whether it holds any entries:

```csharp
var jsonElement = jsonDocument.RootElement;
var alerts = jsonElement.GetProperty("features").EnumerateArray();

if (!alerts.Any())
{
    return "No active alerts for this state.";
}
```

Here `jsonDocument` is the parsed response from `/alerts/active/area/{state}`. When `features` is empty, the tool answers with the plain sentence "No active alerts for this state." Priya copies the same check into her own tool.